A research director reviewing a draft on a packaging manufacturer finds five years of forecast numbers and no explanation of what they rest on. He wants a checklist to send back to the author. One exists in the equity research report template of the initiating-coverage skill, in Anthropic's anthropics/financial-services GitHub repository. Under its forward projections, the template lists four kinds of key assumptions: revenue growth drivers, margin progression, CapEx (capital expenditure) as a percentage of revenue, and working capital.

It also calls for three charts beside the forecast. A revenue bridge shows the growth drivers, a margin waterfall shows the path to profitability or margin expansion, and a third chart traces the free cash flow trajectory. The template requires charts to be generated as image files with Python (matplotlib or plotly) before the Word document is created, then embedded in it.